brand-vs-brand, part of the AdWhispr Ads & Marketing Agent plugin in the Claude marketplace, puts two brands' ad strategies side by side. Its listing names four points of comparison: ad volume, longevity, format mix, and the angles each brand leans on. It is meant for cases such as a user naming two competitors or asking how two brands compare.